**Q: The `_restored` database in a self-hosted Claude Managed Agents restore is just a staging copy, so permissions can wait until the end, can't they?**

Don't defer them. In this restore, the backup is loaded into a newly created second database, and any PostgreSQL role can connect to a new database and read its live session text.

Check how your current database is configured. If it restricts `CONNECT`, or if it has default privileges set, repeat those settings on the second database right after you create it. The settings don't belong at the end of the procedure. They go immediately after the `CREATE DATABASE` step.